**How to check model support before moving a compaction loop to AWS**

Suppose an application uses on-demand compaction, the beta (`compact-2026-09-04`) that summarizes a conversation into a `compaction` block on request, and it is moving off the Claude API. Support varies by platform, so check the model first.

**Step 1: know the starting list.** The Claude API's Messages API covers Claude Haiku 5.5; Sonnet 4.6, 5, 5.5 and 5.6; Opus 4.6, 4.7, 4.8, 5, 5.5 and 5.6; Fable 5, 5.1 and 5.2; and Mythos 5, 5.1, 5.2 and Mythos Preview.

**Step 2: for Claude Platform on AWS,** expect the same list without the Mythos family. The beta there covers Claude Haiku 5.5; Sonnet 4.6, 5, 5.5 and 5.6; Opus 4.6, 4.7, 4.8, 5, 5.5 and 5.6; and Fable 5, 5.1 and 5.2.

**Step 3: for Amazon Bedrock (bedrock-runtime),** the beta covers Claude Haiku 5.5; Sonnet 4.6, 5, 5.5 and 5.6; Opus 4.6, 4.7, 4.8, 5, 5.5 and 5.6; Fable 5, 5.1 and 5.2; and Mythos 5.1 and 5.2. Call the InvokeModel API and place the beta in the request body.

**Step 4: for Amazon Bedrock's Messages API,** the beta covers Claude Haiku 5.5; Sonnet 5 and 5.5; Opus 4.7, 4.8, 5 and 5.5; Fable 5 and 5.1; and Mythos 5 and 5.1.

A loop on Claude Opus 5.5 is supported on all four. One on Claude Sonnet 4.6 is missing from Amazon Bedrock's Messages API, and Claude Mythos Preview appears on none of the three AWS lists.